Enterprise Managed Auth, the Claude Team and Enterprise feature that signs users in to a connector without OAuth consent, compares the authorization server's `issuer` and `token_endpoint` hosts with the connector's MCP tunnel domain. For a connector at `https://docs.abc123.tunnel.anthropic.com/mcp`, that domain is `abc123.tunnel.anthropic.com`. Claude signs users in when both hosts are `docs.abc123.tunnel.anthropic.com`, or both are `auth.abc123.tunnel.anthropic.com`. It refuses when both are `auth.xyz789.tunnel.anthropic.com`, which is another tunnel. It also refuses when `issuer` is on the tunnel but `token_endpoint` is on `auth.example.com`, and whenever `issuer` is on `auth.example.com` or `auth.example.corp`.